A help-desk trainer at a car rental firm is writing a cheat sheet for agents who see four-digit errors while browsing a page together with a customer. He wants the codes sorted by what went wrong.

The `zoom-cobrowse-sdk` skill in the partner-built Zoom plugin (anthropics/knowledge-work-plugins) groups Zoom Cobrowse SDK session error codes by cause:

- Session start/join failures are 1001, 1011 and 1016.
- Session limit errors are 1002, 1004, 1012, 1013 and 1015.
- PIN code errors are 1006, 1008, 1009 and 1010.

He can add detail for several of them. Code 1004 (`SESSION_COUNT_LIMIT`) goes with the limit of one active session per browser, 1012 with one customer per session, and 1013 with five agents per session. Code 1008 (`SESSION_PIN_INVALID_FORMAT`) goes with the 10-character maximum PIN length. Solutions are in `troubleshooting/error-codes.md`.